**Handover letter: the `ant` commands behind our self-hosted environment**

Hi Tomasz,

You are taking over the self-hosted environment next week, so here is how we reach it from `ant`, Anthropic's CLI for the Claude API.

Nearly everything you will touch starts with `beta:`. That prefix covers environments, agents, sessions, deployments, vaults and memory stores. When someone asks about a particular agent, pull it up by ID:

```sh
ant beta:agents retrieve --agent-id agent_01...
```

The environment's work queue is driven and monitored through four commands in two groups. `ant beta:worker` has `poll` and `run`, and `ant beta:environments:work` has `stats` and `stop`. People mix up where each action lives, so remember that `stats` and `stop` hang off `environments:work` and not off `worker`.

I have deliberately not copied out their flags. The installed binary will tell you, because `--help` after any subcommand prints what it accepts:

```sh
ant beta:worker poll --help
ant beta:worker run --help
ant beta:environments:work stats --help
ant beta:environments:work stop --help
```

If you lose track of what resources exist at all, plain `ant --help` lists them.

One more thing concerns hosts. `--base-url` is a global flag that overrides the API host for the command it is attached to. The `ANTHROPIC_BASE_URL` environment variable can also redirect the CLI, so check for it in your shell. To name Anthropic's host explicitly, write:

```sh
ant models list --base-url https://api.anthropic.com --format json
```

Good luck,
Ines